Consider a team planning an agent that runs in fast mode and depends on webhooks, hosted on Anthropic's own Google Cloud platform. The model choice is settled for them: Claude Opus 5.5 is the sole model with fast mode in Managed Agents on Claude Models on Google Cloud (Anthropic managed). The webhook half of the plan is open. Nobody has confirmed Managed Agents webhooks on that platform, so the team should run a test first unless the feature's documentation page names it.